**Q: I'm new to managing Anthropic resources with Terraform. How do I see what a particular role is allowed to do?**

Use the `anthropic_rbac_role_permissions` data source in the Anthropic Terraform provider. It lists the permissions of one RBAC (role-based access control) Role at a time. Its only required argument is the string `rbac_role_id`, which is the ID of that role.

```hcl
data "anthropic_rbac_role_permissions" "example" {
  rbac_role_id = "<ID of the RBAC Role>"
}
```

The provider is in public beta, so breaking changes may require updates to your configuration. Install it from `anthropics/anthropic`, the only official source address. A provider runs with access to your Anthropic credentials, and one installed from any other address could read them.